**Q: What makes lockout advice show up in the machine decision on the morning-plant-pulse short Operations page?**

The machine decision is the item under "Today's decisions" for the worst asset by downtime month to date. In the Claude for Manufacturing plugin's morning-plant-pulse skill, lockout appears there in either of two situations. The first is when the asset is on the lockout list or under repair. The second has two conditions that must hold together: the asset's records show a repeat failure or a seizure, and it has not been diagnosed since. When lockout advice is given, the decision includes the sentence "Precaution, not a finding: …".